**Questions and answers: tools, memory and later tasks in Claude's nonprofit setup**

These answers describe the scenario in "Claude for nonprofits in action: getting started," a Claude Academy tutorial about an operations lead who sets Claude up for her organization.

*What habit does the tutorial teach?*
Its summary line is "Tell Claude where things live, once." The user spends one setup teaching Claude where the organization keeps everything, so that the knowledge can serve tasks that come afterward.

*Can Claude reach all of the organization's tools from the start?*
In the scenario, it cannot. There is exactly one tool that Claude can't reach yet during setup.

*Who fixes that gap?*
The user does. The operations lead connects the missing tool.

*Where does the knowledge go when setup ends?*
It goes to memory. After its questions have been answered and the missing tool has been connected, Claude saves the map, which is its record of where the organization keeps everything.

*What does the saved map make possible?*
The tutorial's example is a grant report whose deadline arrives weeks after the map was saved. Claude heads directly for the right tools and writes a draft of the report.